Coinversa Pulse, a Claude marketplace plugin for Hyperliquid trading data, offers over 100 tools, and all of them are read-only. Its listing states that Coinversa "never places trades, never touches funds and never asks for wallet keys." It also carries a limit on how the output should be taken: "Market data and analytics only, not investment advice."